Accountants, finance teams and the businesses that those professionals serve are the stated audience of one plugin in the Claude marketplace. That plugin presents itself under the line "Fastest way to manage money", which is its listing's own claim. The plugin's name is Jaz Accounting, and its marketplace page sits at the address claude.com/marketplace/plugins/jaz-accounting, where a link offers to add it to Claude.